An access token or Developer API key from the Claude Platform covers a workspace or organization, but it is the wrong credential for triggering a Claude Code routine over HTTP. That call expects a much narrower secret, limited to a single routine and carrying no read access. The secret is recognizable by its `sk-ant-oat01-` prefix, comes from the Claude Code web UI, and travels in the header `Authorization: Bearer <token>`. It is the per-routine bearer token of the routine fire endpoint, an experimental API whose token semantics could still change.